How can an app tell that an ID token from a Claude sign-in is genuine? It checks the signature Anthropic puts on each token. In this beta feature the signature is produced with one of only two algorithms. An app whose Claude Console configuration has been switched to RS256 receives tokens signed with RS256. Any app that hasn't made that switch receives tokens signed with the default, ES256.